A developer may want a workspace's safeguards bucket attached even though Anthropic has rejected the bucket offered for transcripts. In customer-owned storage for Enterprise Frontier Safeguards, a Claude Platform beta, there is a fallback that applies whichever check caused the refusal: resend the Admin API attach request unchanged except for one omitted field. Should Anthropic accept it, `safeguards_storage` alone ends up attached to the workspace. The field to drop from the request is `transcripts_storage`.